After a workshop, an instructor named Dmitri has a handful of throwaway demo conversations with Claude in VS Code. Archiving would only tuck them away, and he wants them removed for good.

The Claude Code VS Code extension can delete a session, its term for a saved conversation. Two requirements apply: the **New Look** setting must be on, and he needs Claude Code v2.1.339 or later.

Dmitri clicks the Claude icon in the Activity Bar to open the sessions list, right-clicks a demo session, and selects **Delete...**. This works for a session that isn't open in a chat, so he closes any demo conversation he still has showing before he right-clicks it.

A delete can't be undone. He checks each session first to be sure it isn't one of his real lesson-planning conversations.